**Why does the Claude for Manufacturing intake skill check whether we can build a part before it even asks the customer anything?**

The order is deliberate. In Anthropic's Claude for Manufacturing plugin (GitHub repository anthropics/claude-plugins-official), the `customer-inquiry-intake` skill runs its manufacturability constraint check, a test of whether the plant can make the part as specified, ahead of two later steps: sending questions to the customer and making the bid/no-bid call. Placing it first serves two ends. A job that cannot be built as specified gets caught at intake rather than after someone has spent hours pricing it. The plant also avoids asking a customer, in the skill's words, "five questions about a part it physically cannot make."